A continuation prompt is a new user message, such as "Please continue", used as a last resort when the Claude Messages API keeps returning empty `end_turn` responses after the message structure has been fixed. An unmodified retry won't help, because Claude has already determined that it's done. Skip the prompt if an async tool call is still running. In the Python SDK with `claude-opus-5-6`:

```python
def handle_empty_response(client, messages):
    response = client.messages.create(
        model="claude-opus-5-6", max_tokens=1024, messages=messages
    )

    if response.stop_reason == "end_turn" and not response.content:
        messages.append({"role": "user", "content": "Please continue"})

        response = client.messages.create(
            model="claude-opus-5-6", max_tokens=1024, messages=messages
        )

    return response
```